`BetaManagedAgentsAgentParams` is the typed agent reference that a Claude Managed Agents (beta) session accepts in the Java SDK. It carries the agent's ID through `.id(...)` and the agent's version through `.version(...)`, and it is passed to `.agent(...)` on `SessionCreateParams.builder()`. Despite the word "agent" in its name, the class lives in `com.anthropic.models.beta.sessions` and is not part of the `agents` package.

```java
import com.anthropic.models.beta.sessions.BetaManagedAgentsAgentParams;

.agent(BetaManagedAgentsAgentParams.builder()
    .id(agent.id())
    .version(agent.version())
    .build())
```